The `anthropic` package is the Anthropic SDK for Python, used to call the Claude API from Python code. In a new project it is installed last, after the directory and the virtual environment exist:

```bash
mkdir claude-quickstart && cd claude-quickstart
python3 -m venv .venv && source .venv/bin/activate
pip install anthropic
```

The first line creates the `claude-quickstart` folder and enters it. The second builds a virtual environment named `.venv` and activates it, and the third installs the SDK.